A quality engineer is writing up a part that measured out of range and wants to say how many times over the limit it was. The limit has already been calculated, and doing the last division mentally looks harmless.

Skills in the Claude for Manufacturing plugin, from Anthropic's `claude-plugins-official` repository, are told not to take that shortcut. The shared file `computed-figures.md` says a ratio comes from the same computation as its parts: "Do not compute a control limit in code and then divide by it in your head." The file shows the kind of error it means to stop, a summary claiming "3.1× the control limit" where the division gives 2.36. In its sample figures block, the code-produced table of reported numbers, the row "Measured ÷ upper control limit" has the value 1.87 and notes "measured and limit both from the same computation."